When checking the output of a custom adapter for a hillclimb eval report on Claude Platform, look first for three arrays that must exist: `metrics`, `variants` and `examples`. Four more fields may be present or absent, namely `source`, `perf_fields`, `metrics_md` and `summary`. The file is JSON, and its keys are written in `snake_case`, as in `perf_fields`. The format is identified by a top-level entry in `state.json` reading `schema: "hillclimb/v2"`.